**Q: MCP server owner here. Minimum token handling for calls from a self-hosted Claude Managed Agents deployment? Also, okay to echo the token in a debug tool's output?**

Verify or introspect the token on each request, and do it before you act on that request. Either method has to cover four properties: issuer, expiry, scope, and audience. These are the access tokens that the deployment obtained from your authorization server in exchange for workload authorization grants. As for the debug tool, no. Keep tokens out of tool results and out of tool descriptions. When a check fails before any tool starts, answer `401` for a missing or invalid token and `403` for a missing scope.